Nine tools come with the Claude marketplace connector described as "Search and access context from meetings." Four of them have meetings or transcripts in their names: SearchMeetings, ReadMeetings, SearchTranscripts and GetTranscriptsForMeetings. Three more are search tools, named SearchCalendarEvents, SearchEmails and SearchSupportArticles. FindProfiles and FindDomains complete the set. The connector that supplies all nine to Claude is Circleback.